**What kinds of video does the Screen Browser plugin handle? Need one for a pitch deck.**

A pitch deck video is among the types named. The Screen Browser plugin in the Claude marketplace includes a component called `screenbrowser`, and its description says that it records a video of a web app with Screen Browser. The description names a demo, tutorial, walkthrough, promo, onboarding or launch video, or a video for a pitch deck. It also states when the component applies: it should be used when someone asks to make a video of their app.